**Python `query` with `StreamEvent`: printing streamed text**

`query` from `claude_agent_sdk`, called with `include_partial_messages=True`, yields `StreamEvent` messages that wrap raw API events. The Claude Agent SDK program below imports `StreamEvent` from `claude_agent_sdk.types`, allows the `Bash` and `Read` tools, and prints each `text_delta` chunk found inside a `content_block_delta` event as soon as it arrives.

```python
from claude_agent_sdk import query, ClaudeAgentOptions
from claude_agent_sdk.types import StreamEvent
import asyncio


async def stream_response():
    options = ClaudeAgentOptions(
        include_partial_messages=True,
        allowed_tools=["Bash", "Read"],
    )

    async for message in query(prompt="List the files in my project", options=options):
        if isinstance(message, StreamEvent):
            event = message.event
            if event.get("type") == "content_block_delta":
                delta = event.get("delta", {})
                if delta.get("type") == "text_delta":
                    print(delta.get("text", ""), end="", flush=True)


asyncio.run(stream_response())
```